To plan a campaign, review content or produce a deck, a verified nonprofit can use the marketing skills in Anthropic's Claude for Nonprofits plugin. Mapping where records are kept, maintaining a voice guide and getting answers from the organization's own AI policy belong to a separate area of the same plugin, which Anthropic labels "knowing your organization". These are two of the plugin's four skill areas.